Menu descriptions for a food-truck ordering app come from Claude Opus 5 with reasoning switched off. Hoping for livelier copy, the Java developer raises the effort level to the second-highest step, `XHIGH`, and each call now ends in a 400. Nothing else in the request changed.

The Claude API ties the two settings together on this model. Claude Opus 5 thinks by default, and the Java SDK's `ThinkingConfigDisabled` turns that off, but it is accepted only when effort is `HIGH` or lower. Pairing it with `XHIGH` or `MAX` returns a 400.

One way out is to keep `ThinkingConfigDisabled` and stay at `HIGH` or below:

```java
.outputConfig(OutputConfig.builder()
    .effort(OutputConfig.Effort.HIGH)
    .build())
```

The other is to keep `XHIGH` and drop the disabled config. With `.thinking(...)` omitted, Claude Opus 5 runs adaptive thinking, choosing when and how much to think.